Creating a workspace for an organization from Go means a POST to /v1/organizations/workspaces, which produces a `*anthropic.BetaWorkspace`. In the Anthropic Go SDK that request is the beta method `client.Beta.Organization.Workspaces.New`, called with `anthropic.BetaOrganizationWorkspaceNewParams`. The same service handles reading, changing, listing and archiving through `Get`, `Update`, `List` and `Archive`. A workspace's rate limits, members and service accounts are reached through its sub-services `RateLimits`, `Members` and `ServiceAccounts`.

```go
// params is an anthropic.BetaOrganizationWorkspaceNewParams
workspace, err := client.Beta.Organization.Workspaces.New(ctx, params)
```